**Q: I'm not technical at all. I was told you have to hand-write files to make a Claude skill, so I assume it's off the table for me?**

Writing the files yourself is only one of two paths to a Claude skill, a reusable playbook that teaches Claude a workflow. That path suits people who want full control over structure and implementation. The other path is creating the skill through conversation with Claude. You describe your process in your own words, and Claude handles the formatting and structure. This conversational route makes Skills accessible to anyone, regardless of technical background, so it fits your situation. Choose hand-written files if you want to control every detail of the implementation, and choose conversation if you would rather explain and let Claude structure it.